**A Linux build host refuses to start Claude Code over SSH**

Priya administers a shared build server. A developer's SSH remote session in Claude Desktop shows the card `Couldn't start Claude Code on <host>`, and **View details** reports a wrong owner on `/etc/claude-desktop-ssh/settings.json`. Her first idea is to run `chown` on the file.

That repair is unsafe even where the details suggest it, because an account that has the file open can still write to it. When another account may have been able to change what `/etc/claude-desktop-ssh` holds, the fix is to replace the whole folder. Priya builds a fresh folder at `/etc/claude-desktop-ssh.new` and swaps it in for the old one, which is kept as `/etc/claude-desktop-ssh.old`. She runs the commands as root in a terminal on the host. Before starting, she reads the warning about lost turns, which applies to this repair too.